"Let it run free, and clamp down only if it gets expensive" was the plan for a genealogy app's family-tree agent. The developer wrote a watcher that tries to attach a spending limit to a job already under way, and every attempt returns a 400 error.

In Claude Managed Agents (beta), a session budget is a hard spend ceiling, and it can be attached only in the call that creates the session. An existing session without one rejects it. A session that starts with a budget is flexible, because its cap can be changed or removed at any time. The fix is to begin with a roomy cap, here $20 in the Python SDK (`amount` is in US cents):

```python
session = client.beta.sessions.create(
    agent=agent.id,
    environment_id=environment.id,
    budget={
        "type": "limit",
        "max_list_cost": {"amount": "2000", "currency": "USD"},
    },
)
```

The watcher can lower it later, provided the new value is strictly greater than the list cost already consumed.